While retiring the API key from a fitness app's workout-plan generator, a developer "clears" it in the launch script by assigning nothing to it:

```bash
export ANTHROPIC_API_KEY=""
```

He expects the Anthropic SDK to move on to Workload Identity Federation, which exchanges his identity provider's JWT for an Anthropic token. Authentication fails with an empty credential.

The variable is still exported. The SDK picks credentials in order of precedence, and a credential environment variable set to an empty string can win its slot in that order. The SDK then authenticates with the empty value.

Removing the variable entirely fixes it:

```bash
unset ANTHROPIC_API_KEY
```

The same applies to any credential environment variable that the SDK reads: write `unset VAR` to take it out of consideration, and avoid `VAR=""`.